**What a Chat or Cowork choice in the message box means for MCP Apps**

If Claude's message box asks a user to pick **Chat** or **Cowork**, that user won't see MCP Apps listed on the Artifacts page through global entry points, the tool marks that let people open an app directly. The choice indicates an account without the unified Claude experience, in which chat and Cowork are combined, and entry points depend on that experience. Someone in this position reaches the app by asking Claude for it during a conversation.